An automation engineer at an agricultural equipment dealer sees a bare "403" in her logs whenever a script tries to enable a workload identity federation rule for a workspace. The script records only the status number, so she cannot tell one kind of refusal from another.

The response body can hold more detail. The Claude API's Add Federation Rule Workspace endpoint, `POST /v1/organizations/federation_rules/{federation_rule_id}/workspaces` in the beta organization API, lists one error code of its own: `sandbox_egress_restricted`, returned with HTTP status 403. The code appears as the value of `error.details.error_code` in the body. The endpoint can also return the general HTTP errors that any method may produce. She should change the script to log `error.details.error_code` alongside the status, then check whether the value is `sandbox_egress_restricted`.